**When group membership is not in the `groups` claim**

Identity providers do not all put group membership in the same place in the id_token. The Claude apps gateway looks in a claim named `groups` unless told otherwise. App roles from Microsoft Entra arrive under `roles` instead, and other tokens bury the values in a nested claim, which an RFC 6901 JSON Pointer such as `/resource_access/gateway/roles` can reach. Either form, flat key or pointer, goes in `oidc.groups_claim` in `gateway.yaml`.

```yaml
oidc:
  groups_claim: roles
```